**Readable labels for a change feed**

Wei is building a chat bot that tells a marketing agency's staff when they gain or lose the ability to make decks, documents or dashboards in Claude. He needs to turn raw identifiers into names. The data comes from the Claude Compliance API: `GET /v1/compliance/activities` returns `ClaudeOrganizationSettingsUpdated` activities, and their `updates` arrays record changes to the settings that let members create Anthropic's built-in Artifact types. His lookup table:

```json
{
  "artifact_type_slides_enabled": "Slides",
  "artifact_type_design_enabled": "Design",
  "artifact_type_design_systems_enabled": "Design systems",
  "artifact_type_docs_enabled": "Claude Docs",
  "artifact_type_motion_enabled": "Motion",
  "artifact_type_dashboards_enabled": "Dashboards"
}
```

Each key is the `type` of an entry. The entry's `previous_value` and `current_value` are optional booleans or null. Wei should match full strings, since the Design and Design systems identifiers begin alike, and note that Claude Docs uses `docs` without a `claude` prefix.